**Adapting one command block for Argo CD and `kubectl apply`**

Teams that deploy a Claude Enterprise MCP tunnel install with Argo CD or `kubectl apply` (Kustomize included) remove it by following the Helm instructions wherever their tool has none of its own. The stop step is where the tools diverge. With plain Helm it reads:

```bash
kubectl -n mcp-tunnel scale deployment/mcp-tunnel --replicas=0
kubectl -n mcp-tunnel wait --for=delete pod --timeout=330s \
  -l app.kubernetes.io/instance=mcp-tunnel,app.kubernetes.io/component=gateway &&
  helm uninstall mcp-tunnel -n mcp-tunnel
```

For the other two tools, drop `helm uninstall` and the `&&` in front of it:

```bash
kubectl -n mcp-tunnel scale deployment/mcp-tunnel --replicas=0
kubectl -n mcp-tunnel wait --for=delete pod --timeout=330s \
  -l app.kubernetes.io/instance=mcp-tunnel,app.kubernetes.io/component=gateway
```

Argo CD adds a precondition: automated sync is turned off before either command runs. When the gateway pods are gone, an Argo CD user deletes the install's Application, and a `kubectl apply` user deletes the resources in the install's manifests from the cluster. Should the wait time out in either version, inspect `kubectl -n mcp-tunnel get pods` for a stuck pod before trying again.

At the end of the removal, after the install's Secrets are deleted, `kubectl -n mcp-tunnel get pods,secrets` should show nothing from the install. Three kinds of leftover are handled differently:

- Renewal pods that stay on Argo CD are an accepted exception.
- A failed setup Job or its pods are removed, with the Job's objects, by the command below.
- An object that stays on Argo CD needs its `argocd.argoproj.io/hook-finalizer` finalizer removed, and `kubectl edit` is one way to do it.

```bash
kubectl delete job,sa,role,rolebinding,netpol -n mcp-tunnel \
  --field-selector metadata.name=mcp-tunnel-setup
```